**Q: We see different Zoom webhook problems on different days: sometimes nothing arrives, sometimes 401s, sometimes the same event twice. What usually causes each?**

Those three symptoms are the ones covered by the fast decision tree in the Zoom plugin's webhooks preflight runbook, in Anthropic's knowledge-work-plugins repository.

- **No events received** points to an unreachable endpoint or a wrong subscription.
- **401 invalid signature** points to a raw body mismatch or a secret mismatch. A raw body mismatch happens when the bytes you hash differ from the original request, for example after re-stringifying JSON.
- **Duplicate events** point to missing idempotency, meaning the handler isn't safe to re-run, or to delayed responses.

Each symptom has two candidate causes, so check both for whichever problem you see.